**Q: I'm new to slash commands. What do I type after `/status-report` in the Operations plugin so it knows what to report on?**

The argument hint for the `/status-report` command in Anthropic's Operations plugin is:

```
[weekly | monthly | quarterly] [project or team]
```

The first part sets the reporting period, and you pick one of weekly, monthly or quarterly. The second part names the subject of the report, which can be either a project or a team. A monthly report on a team you call Logistics would look like this:

```
/status-report monthly Logistics
```

Both pieces show up in the report's title, which the skill's template writes as "Status Report: [Project/Team] — [Period]".